Three requests landed on the backlog of a wedding-planning app in one week: finance wants a smaller Claude bill, design wants the reasoning text gone from the chat, and an engineer proposes removing the reasoning altogether to settle both.

Claude Platform has a separate control for each goal.

For faster or cheaper responses, lower effort. Claude can still think about the rare hard request, such as a seating plan with many constraints.

For hiding thinking text from users, set `display` to `"omitted"` in the thinking configuration.

Turning thinking off through `thinking.type` on the Messages API suits narrower cases: a short task measured as still too slow at `low` effort, or code built and tested with no thinking, until it is tested again. It lowers quality on multi-step tasks, and many models don't allow it. Here, lower effort answers finance and `"omitted"` answers design.